**Q: My MCP server authenticates through a `headersHelper`. As I understand it, once a tool call comes back 401, I have to reconnect by hand in Claude Code. Still true?**

No, that changed in Claude Code 2.1.193 (June 25, 2026). That release improved `headersHelper` authentication for MCP (Model Context Protocol) servers: when a tool call returns HTTP 401 or 403, the helper re-runs and the server reconnects automatically. Those two status codes are the stated triggers.

Version 2.1.193 also added a startup notice that appears when MCP servers need authentication. The notice points you to `/mcp`, the interactive MCP menu, so you learn about the problem when Claude Code starts. Check your version with `claude --version` if you still find yourself reconnecting manually.